Strict input validation is house policy at a board-game rules assistant, so its callback handler rejects any query parameter it doesn't recognize. Every customer returning from Claude's approval page now hits a validation failure over a field called `iss`.

That field is intentional. Claude Platform OAuth implements authorization server issuer identification (RFC 9207), which means `auth.claude.com` puts an `iss` parameter on every redirect to your app. The parameter identifies the authorization server that issued the response.

"Every" includes failures. When the person declines or something goes wrong, the redirect URI receives `error`, `error_description`, `state`, and `iss`. The handler's schema should therefore accept `iss` on both the success path and the error path. One case produces no redirect at all: an expired or already used `request_uri` leads to an error page. Claude Platform OAuth is a beta service, so parameters can change.